The strings `"full_egress"`, `"package_managers"`, `"custom"` and `"unspecified"` are the values that the Claude Compliance API reports for an organization's code execution domain allowlist template; null is also possible. They fill the `previous_value` and `current_value` fields, which give the template immediately before and immediately after a change. In the activity feed at `GET /v1/compliance/activities`, such a change is part of a `ClaudeOrganizationSettingsUpdated` activity, and its entry in `updates` carries the type `code_execution_domain_allowlist_template_changed`.